**A hookify rule file, read from top to bottom**

Hookify is a plugin in the GitHub repository anthropics/claude-plugins-official that lets people create custom hooks without editing complex `hooks.json` files. Each rule lives in a lightweight markdown file that names a pattern to watch for and a message to show when that pattern matches. One example that ships with the plugin is `plugins/hookify/examples/console-log-warning.local.md`. It defines a rule called `warn-console-log`, whose job is to raise a warning when a `console.log` statement is being added.

The file has two parts. At the top sits YAML frontmatter, a block of key-value settings between two lines of three dashes. Below it comes ordinary markdown, which is the message itself. The complete file reads:

```markdown
---
name: warn-console-log
enabled: true
event: file
pattern: console\.log\(
action: warn
---

🔍 **Console.log detected**

You're adding a console.log statement. Please consider:
- Is this for debugging or should it be proper logging?
- Will this ship to production?
- Should this use a logging library instead?
```

Five fields make up the frontmatter: the rule's `name` is `warn-console-log`, `enabled` is `true`, the `event` is `file`, the `pattern` is `console\.log\(`, and the `action` is `warn`.

Everything after the closing dashes is shown when the pattern matches. Under the heading "Console.log detected", the message raises three points: whether the statement is meant for debugging or ought to be proper logging, whether it will ship to production, and whether a logging library would be the better choice.